Five candidate models sit on a crossword publisher's shortlist for its clue generator: Claude Opus 5.6, Opus 4.7, Opus 4.6, Opus 4.5, and Sonnet 4.6. The developer plans to run the winner on Azure's own infrastructure, the option recommended for most workloads on Claude in Microsoft Foundry.

None of the five has a Hosted on Azure version. `claude-opus-5-6`, `claude-opus-4-7`, `claude-opus-4-6`, `claude-opus-4-5` (deprecated), and `claude-sonnet-4-6` deploy only as Hosted on Anthropic, where inference runs on Anthropic infrastructure. Claude Opus 5.6 carries a further condition: as a Covered Model, it requires 30-day data retention unless the customer qualifies for zero data retention.

The publisher can either accept Anthropic hosting or test an Opus or Sonnet model that Azure hosts, such as `claude-opus-5-5`, `claude-opus-4-8`, or `claude-sonnet-5-6`.